**Busy plugin or clashing skill name: two conflicts during a rollback**

A rollback or promotion through the Claude Enterprise Plugins API can collide with unfinished work on the same plugin, either an upload or a second change of served version. A short pause and a retry is the remedy, and the signal is a `409` carrying no `error_code`. A different conflict affects plugins in the library marketplace: an organization skill now holds the name of a skill inside the chosen version. Picking another version, uploading a build with a renamed skill, or removing the organization skill in claude.ai resolves it. `POST /v1/organizations/plugins/{plugin_id}` reports that case as `409 skill_name_taken`.